**How to start using Claude Code with Google Cloud's Agent Platform**

Google Cloud's Agent Platform is the current name of what was formerly Vertex AI. It is the Claude Code deployment option best suited to GCP-native deployments, where GCP means Google Cloud Platform.

1. **Prepare GCP credentials.** On this platform Claude Code authenticates with GCP credentials.

2. **Launch the setup wizard.** Run Claude Code in a terminal:

   ```
   claude
   ```

   When the login prompt appears, choose **3rd-party platform**. This opens an interactive setup wizard, which is available for Google Vertex AI and also for Amazon Bedrock.

3. **Leave prompt caching alone.** It is already enabled by default here, as it is on Claude for Teams and Enterprise, Anthropic Console, Amazon Bedrock, Claude Platform on AWS and Microsoft Foundry.

4. **Know where the money goes.** Usage is billed pay-as-you-go through GCP, and costs are tracked in GCP Billing.

5. **Note the regions and controls.** The platform is available in multiple GCP regions, and its enterprise features are IAM roles and Cloud Audit Logs.

6. **Consider a gateway for sign-in.** If your organization wants developers to sign in through its identity provider (IdP), look at the Claude apps gateway. It is a gateway that you host yourself, and it adds IdP sign-in in front of your cloud provider or the Anthropic API.

Once a session is running, the `/status` command in Claude Code shows which provider it is using.